A data engineer, Ruben, is porting a plugin's guard script to a server that his team reaches by SSH from Claude Desktop. The script keeps a log and a list of "already approved" commands in a storage folder that the plugin used to hand it as an argument.

That folder came from `${CLAUDE_PLUGIN_DATA}`, and it has to be replaced when a plugin's hook is copied into Claude Code managed settings on the remote machine. In the hook, Ruben takes out each argument that contains `${CLAUDE_PLUGIN_DATA}`. He changes the script to create a folder in `$HOME` and to use it in place of the variable or the removed argument.

The log can live there, but the approvals list can't. Users can change files in that folder, so the hook's decision to block or allow an action must not rest on them.